A contractor's start date falls through after you have already asked them to join your Claude Enterprise (claude.ai) organization. First check where the invitation stands, then cancel it while it is still unaccepted. In the Admin API both steps use the invite's own path:

```
GET    /v1/organizations/invites/{invite_id}
DELETE /v1/organizations/invites/{invite_id}
```

The invitation was originally created with `POST /v1/organizations/invites`, and a `GET` on that collection path lists invites for status tracking.